**Parsing the `status` object: which extra fields can I expect besides `type`?**

*I'm deserializing Admin API responses for EFS storage on S3 and want to handle each case properly.*

The fields vary with `status.type`. For an Amazon S3 bucket used as customer-owned storage with Enterprise Frontier Safeguards (EFS, in beta):

| Field | Present for | Meaning |
| --- | --- | --- |
| `healthy` | `available`, `active`, `draining` | Whether the bucket passed its latest check |
| `last_checked_at` | `available`, `active`, `draining` | When that check ran |
| `removal_started` | `draining` | `true` once a delete has begun |

The fourth type, `pending_configuration`, isn't among those that carry these fields. Treat `healthy` with some caution: a daily check that reaches no result leaves it and `last_checked_at` unchanged, even for a bucket that has stopped working.